**Q: I'm not technical. To get my brand on reports from Anthropic's small-business plugin, do I need to look up hex codes for every report?**

No. The `smb-onboard` setup skill captures your brand once, from a pasted website link or a plain-words description such as "forest green and cream," never a hex code, color picker or upload. It is stored in the Website, Brand colors and Logo fields of the `## Business context` block, your business profile. Every color and font in the plugin's artifact style is a CSS custom property, or token, so your stored colors override the house ones on every page automatically. With no brand stored, the house default applies. Component patterns never change either way; only token values do.